**Decision guide: does the Google Merchant Center - Automations.app plugin match the job?**

A merchant browsing the Claude marketplace on claude.com can check a task against the listing for Google Merchant Center - Automations.app with four questions. Each answer below reflects what the plugin's own listing claims.

1. **Is the task a review of a product feed?** Auditing product feeds is the first activity that the listing names, so a general check of a feed matches its description.

2. **Is there a specific symptom to explain?** Two symptoms are covered by name. The listing says that the plugin diagnoses disapprovals, and that it diagnoses missing free-listing visibility. A merchant who has disapprovals, or whose products lack visibility in free listings, has a problem of the kind described.

3. **Is the difficulty deciding what to fix first?** The plugin is listed as prioritizing fixes to the catalog, to shipping and to promotions. A merchant with pending corrections in all three areas would be asking it to rank them.

4. **Is suitable data available?** The listing states that the plugin works from Merchant Center exports or from authorized read-only reports. A merchant should therefore have an export in hand, or a read-only report that has been authorized.

As for what comes in the package, Google Merchant Center - Automations.app includes nine skills, and its marketplace entry labels these 9 skills "instruction-only".